A memory store can be attached to a Claude Managed Agents session that runs in a self-hosted sandbox (beta), where tools execute on your infrastructure. Anthropic stores the memory store, and your sandbox holds a copy for the session, which your worker process downloads after claiming the work. On your side the tasks are preparing the host, configuring sync, and handling read-only stores and conflicts.